`BetaManagedAgentsDeploymentStatus` is the type that gives the lifecycle status of a Managed Agents deployment in the Claude API's beta Deployments API. It is a choice between two string values, `"active"` and `"paused"`, and the type lists no others. Both values are written in lowercase.

```text
BetaManagedAgentsDeploymentStatus = "active" or "paused"
```